A seventh-grade teacher usually hands his strongest students ten more problems of the same kind. They are bored, and he wants an extension that asks something real of them.

Anthropic's `k12-lesson-differentiation` skill sets a quality test in its math reference. Every above-level extension must answer: "what new thinking does this require that the at-level student isn't already doing?" Four types qualify. A new cognitive operation has students analyze, evaluate or create where at-level students apply (a Bloom/DOK shift). Structural insight asks for a generalization, equivalence or inverse relationship that the at-level treats as a single instance. A forward-standard preview brings in a real conceptual element from a higher grade, not just notation or vocabulary. An open generative task has students write a problem, design a counterexample or construct an argument from scratch.

Claude is told to reject notation swaps, more of the same, and restatements.